A museum's web team wants an agent to report how tall each exhibit page on its own site renders. That figure appears nowhere in the visible text, although one line of script would compute it.

Claude's browser use tool includes `javascript_exec`, which runs its `text` input as JavaScript in the page context and returns the value of the last expression as text. It is disabled by default, so the team has to enable it in the toolset entry of the Messages API request:

```json
{
  "type": "browser_toolset_20260801",
  "configs": {
    "javascript_exec": { "enabled": true }
  }
}
```

The script runs in the browser that the team's application operates. Any page can contain text written to manipulate Claude, so `javascript_exec` should stay disabled unless a task needs it. Agents that only read and click can leave it off.